`get_final_message()` is the method on a Python `BetaMessageStream` that returns the accumulated message for one turn. It is used with the tool runner in Claude's Python SDK, a beta helper that automates tool calls, when the runner was created with `stream=True`. Loop over the runner, loop over each stream's events, and then call the method. The pattern below ends by printing `runner.until_done()` once the loop is over.

```python
for message_stream in runner:
    for event in message_stream:
        print("event:", event)
    print("message:", message_stream.get_final_message())

print(runner.until_done())
```